**Users watch files change with no explanation**

A website builder offers a coding agent on Claude Opus 5.6. Shop owners type a request, then see tool activity begin before they have heard what the agent intends to do.

In agentic coding, Claude Opus 5.6 can start calling tools before it tells the user its plan. Adding this text to the system prompt sent through the Claude API gets the plan first:

```text
Before you start, tell the user in a sentence or two what you plan to do. While you work, give the user a short update alongside your next tool call whenever you start a major new part of the work, change your plan, or launch something slow.
```

The first sentence requests the opening plan, and the second names three moments for an update. Make this system prompt change in new conversations only.